**Q: I saw `platform_telemetry_destination_workspace_added` in our Claude activity feed, so that workspace's spans are now flowing to the destination, right?**

That depends on the type of the destination's workspace list. In the Claude Compliance API's feed (`GET /v1/compliance/activities`), the event only says that a workspace was added to the list.

| Activity | List type "include" | List type "exclude" |
|---|---|---|
| `platform_telemetry_destination_workspace_added` | Starts receiving the workspace's spans | Stops receiving them |
| `platform_telemetry_destination_workspace_removed` | Stops receiving them | Receives them again, unless the destination was deleted |

The removed event has two possible causes: a change to the list, or deletion of the destination itself. A removal from an "exclude" list caused by deletion doesn't restart delivery.